PauseDeployment is the Claude Managed Agents (beta) operation that suppresses the scheduled triggers of a deployment, which is an agent set to run on a recurring cron schedule.

```
POST /v1/deployments/{deployment_id}/pause
```

The pause is reversible. It also affects only the schedule: manual runs are still allowed while the deployment is paused. Python and TypeScript expose the operation as `client.beta.deployments.pause`.